**Decision guide: which kind of 403 did the limited sandbox get?**

A 403 received by code in a `limited` cloud sandbox of Claude Managed Agents (beta, header `managed-agents-2026-04-01`) can mean several things. The message text decides what to do next.

**Does the error name a blocked host?** Then it is not a Claude API sandbox-restriction error. Review which hosts the environment's networking setup allows.

**Was the request about a memory store, a memory or a memory version?** Two messages are possible. `This credential's organization is not allowed from this sandbox or network.` opens the error when another organization owns the key. Other requests that change these resources get a message opening with `Requests sent from a sandbox with restricted network access are not allowed to create, change or delete memory stores or memories.`

**Was it a vault credential request that set something in `auth`?** If the content of that field (`Auth` in C# and Go) caused the refusal, the message starts `Requests sent from a sandbox with restricted network access are not allowed to set`.

**Is the message `Access restricted by network policy. Contact IT Administrator.`?** The Claude API sends this for the remaining restricted calls that fail with 403, the ones with no vault-specific or memory-specific message. Its wording mentions network policy, but it is a sandbox-restriction error from the API.

Only the first branch points to the host configuration. In every other branch, the call should be made from outside the sandbox, and extending `allowed_hosts` (`allowedHosts` in Java and PHP, `AllowedHosts` in C# and Go) will not help.